# Working with Company Documents through Legistry

Legistry describes itself as handling formation, bookkeeping and taxes for corporations (Kapitalgesellschaften) in Germany. Its connector in the Claude marketplace gives Claude access to the data of a user's GmbH or UG, and documents form one of the listed areas of work. That area has two halves.

The first half concerns papers that already exist. Claude can search, read and name receipts, contracts and official notices, which German calls Bescheide. The second half concerns new papers. Claude can draft employment contracts, loan contracts, management contracts and shareholder resolutions.

These four drafted types are mirrored in the connector's tool list, where each has a create tool and a finalize tool:

```
create_arbeitsvertrag            finalize_arbeitsvertrag
create_darlehensvertrag          finalize_darlehensvertrag
create_managementvertrag         finalize_managementvertrag
create_gesellschafterbeschluss   finalize_gesellschafterbeschluss
```

Read from top to bottom, the rows cover the employment contract (Arbeitsvertrag), the loan contract (Darlehensvertrag), the management contract (Managementvertrag) and the shareholder resolution (Gesellschafterbeschluss).

Two general rules from the listing govern this work. One is about reach: Claude operates with the rights of the user and only for those companies that the user can access, so a search for a contract is confined to those companies. The other is about consent: tools that only read are called without a query, whereas every change is preceded by a request for the user's permission. The listing illustrates a change with issuing an invoice and sending a signature link. Applied to documents, the rule means that reading a stored notice needs no approval and that anything altering the company's data does.